A data analyst named Tomás uses the Claude Code desktop app to rebuild a sample dataset. Claude tries to replace a seed file, the action is blocked, and the work stalls. He wanted that file replaced, and the keyboard steps he has seen colleagues use are for the terminal.

The block comes from auto mode, in which Claude Code skips routine permission prompts and a classifier stops tool calls that it judges irreversible, destructive, or aimed outside the environment. In the desktop app, Tomás can let Claude retry through the conversation itself: his next message names the action and its specifics. He writes, for example, "overwrite `data/seed.json`", which states both what to do and the target. If he sees a prompt that says `Blocked by auto mode`, allowing the action from that prompt is the other route.